A language teacher, Luis, is building a vocabulary game in Claude. He wants all his students to see one scoreboard, while each student's practice notes stay visible only to that student.

Claude artifacts (small tools Claude builds beside a conversation) have two kinds of storage for this. With personal storage, everyone keeps their own private data, the way journal entries stay visible only to their writer. With shared storage, everyone sees and works with the same data, like scores on a game leaderboard. Whoever builds the artifact decides which data uses which, so Luis tells Claude to keep scores in shared storage and notes in personal storage.

Because the builder makes that choice, his students should check whether an artifact uses shared storage before entering anything sensitive. Artifact storage is available on Pro, Max, Ultra, Team, and Enterprise plans, on Claude on the web and Claude Desktop.